**A reviewer asked me this and I wasn't sure: if our firewall only admits Anthropic's addresses, does that prove a request came from Inference hooks?**

It doesn't. Inference hooks requests, for Claude Enterprise organizations, come from `160.79.104.0/21` or `153.61.216.0/21`, but those blocks also carry other Anthropic egress traffic. Allowlisting them shrinks your AI security server's exposure, and that is all it does. Keep verifying the `webhook-signature` header on each request.

While you're reviewing the firewall, confirm that it lists those two blocks, which are part of Anthropic's published outbound IP ranges. The inbound ranges appear on the same page and are the wrong choice, since they don't cover all of these addresses.